# Anatomy of a breakout folder

Anthropic's agent-sdk-workshop repository packages each hands-on agent as a breakout, a folder under `02-breakouts/`. Every breakout needs three files, `config.py`, `run.py` and `README.md`. Copying the template supplies all three along with an empty `data/` directory:

```bash
cp -r extend/_template 02-breakouts/my-agent
```

The Python file `config.py` defines the agent through five settings. `AGENT_NAME` is a string such as `"My Agent"`. `TOOL_CATEGORIES` is a list whose entries are picked from COMPONENTS.md, for example `["knowledge"]`. `SUBAGENTS` is a list of sub-agents, for example `["researcher"]`. `SYSTEM_PROMPT` holds the agent's system prompt, and `DEFAULT_TASK` holds the test prompt that attendees run before any other.

The `data/` directory is tied to the choice of tool categories. The author fills it with mock data, JSON files that match the categories the agent will use. `02-breakouts/freeform/data/README.md` describes the shapes those files take.

`README.md` explains the breakout. It opens with one paragraph on what the agent does and then presents the scenario, meaning the setup and the contents of the mock data. Next come the run command and a list of things to tinker with, which should be specific, such as adding a particular sub-agent or changing the prompt in a particular way. Three to five good test prompts follow, chosen to exercise different parts of the scenario. The README closes on the edge case to watch, explaining the judgment test and how a lazy agent's handling of it differs from a well-prompted agent's.